A client of self-hosted Claude Managed Agents may see its event stream end silently while the turn is still in progress. On releases later than 0.17.0, one cause is an expired single sign-on token: the stream stays open for only 1 minute past expiry. Since no error signals the closure, build the client to obtain a new token, open the stream again, and fill the gap by listing past events.